**Q: I never mentioned my multilingual learners or my kids with IEPs, and Claude didn't ask. What does the k12-lesson-differentiation skill say should happen?**

On the first output turn, if Claude never asked about specific learner needs (the question in rule R8, which covers scope and defaults), Anthropic's skill has it state in chat that UDL defaults were applied and invite specifics. The skill's sample wording reads: "I didn't have details on specific learner needs, so I applied UDL defaults — sentence stems and a vocabulary glossary on all three tier sheets. Tell me about any multilingual learners or students with IEPs or 504 plans and I'll tailor further." The statement is skipped only when the teacher already gave learner information, and Claude then reflects that information instead.